Early 2026 retirements, in date order, for the Claude API and the platforms on its schedule (Microsoft Foundry, Claude Platform on AWS, Anthropic managed Google Cloud):

- Jan 5: `claude-3-opus-20240229`, Claude Opus 3
- Feb 19: `claude-3-5-haiku-20241022`, Claude Haiku 3.5, and `claude-3-7-sonnet-20250219`, Claude Sonnet 3.7
- Apr 20: `claude-3-haiku-20240307`, Claude Haiku 3

None of these four models is available there any longer. This timeline does not cover Google managed Google Cloud or Amazon Bedrock.